**Decision guide: a schedule has gone quiet in self-hosted Claude Managed Agents**

A scheduled deployment starts sessions on a schedule, and you can check its runs for errors. When sessions stop appearing on a self-hosted Claude Managed Agents server, open the runs first. The path forks on whether they report an error.

**If the runs show an error, choose by the scheduled deployment's state.**

| State | How it got there | What to do |
|---|---|---|
| Paused | Something that it uses, such as an environment or a vault, is archived or missing, or an MCP server host is blocked | Its creator fixes the error and unpauses it |
| Archived | Its agent was archived, so the server archived it too | Create another scheduled deployment with an active agent |
| Active | The schedule carries on, but each run fails | Fix the error that the runs report |

The active state is the easy one to misread. Being active says only that the schedule continues, and every run goes on failing until someone removes the cause. The paused state has a condition about who acts: the repair and the unpausing belong to the scheduled deployment's creator.

**If the runs show no error, ask two questions about the servers.**

1. Were they busy or down around the scheduled times? That produces runs that are late and runs that are skipped.
2. Does the server use your own authorization service? Schedules don't run on a server set up that way.